# Decision guide: which frontmatter fields can your skill use?

A skill is a `SKILL.md` file of instructions for Claude, with settings in a YAML frontmatter block. The fields you may put in that block depend on where the skill will be distributed, so settle the destination before writing it.

| Destination | Fields you can use |
| :- | :- |
| Claude Code, at any level, plugin skills included | All fields that Claude Code defines |
| claude.ai upload, Skills API, or `package_skill.py` from anthropics/skills | `allowed-tools`, `compatibility`, `description`, `license`, `metadata`, `name` |

**The skill stays in Claude Code.** Use whatever Claude Code offers, including extensions such as `context`, `hooks`, `paths` and `disable-model-invocation`. Shipping the skill inside a plugin does not narrow this list.

**The skill leaves Claude Code.** Only fields from the Agent Skills spec, the open standard that Claude Code skills follow, are permitted. That means the six names in the second row and nothing more.

**The skill must work in both places.** Write to the spec. Claude Code recognizes each of the six fields, so one file loads there as it is and also passes the unexpected-key check on upload or packaging. Consult the Agent Skills spec and the Skills API requirements as well, since they define the remaining validation on those paths.

**Check the body as well as the header.** Valid frontmatter does not make every feature portable. Body features that exist only in Claude Code, with dynamic context injection as one example, don't function in claude.ai chat or through the API. A skill whose instructions depend on such a feature either belongs in Claude Code or needs a body that works without it.